Illinois employers may not use AI to discriminate in hiring, promotion, discipline or discharge, and must give notice, under an amendment that took effect on January 1, 2026, according to Anthropic's AI Governance Currency Watch in the `ai-governance-legal` plugin. The watch list, current as of May 2026, keeps this apart from an older Illinois rule on consent for video interviews, in force since 2020. The newer law is HB 3773, the Human Rights Act AI amendment, verified with the IL Dept of Human Rights; the older one is AIPA, 820 ILCS 42, verified with the IL General Assembly.